Claude for Teachers is the Claude offering built for K-12 educators. It is separate from Claude for Education, which is aimed at universities and is set up by a university's Admins, Owners, and Primary Owners. A K-12 educator deciding between the two should pick Claude for Teachers and can get started at claude.com/solutions/teachers.